**What comes back after a rename**

Omar builds an operations dashboard for an engineering consultancy. When an administrator relabels a permission group in the firm's Claude Enterprise organization, his page shows only "Saved" and keeps displaying the old label until someone reloads it.

The reply to the rename already holds what he needs. The Claude API's Update RBAC Group endpoint, `POST /v1/organizations/rbac_groups/{rbac_group_id}`, belongs to the beta organization API and returns a `BetaRBACGroup` object representing the RBAC (role-based access control) Group. In the example 200 response, that object includes the group's `id`, `name` and `updated_at`.

Omar updates the table row from the returned `name` instead of discarding the response, and labels the integration as beta in his notes. The feature applies to Claude Enterprise organizations only, and groups provisioned by an identity provider (source type `"scim"`) cannot be modified via the API.